A security analyst at a retail chain already sends every log through Splunk. Her manager asks whether activity from the new AI agent can land in the same place and be matched against other records of the same employee.

Claude Cowork's OpenTelemetry (OTEL) events are compatible with standard SIEM pipelines, the security log systems such as Splunk and Cribl, so they can flow into her existing setup. For matching, the events carry a shared user account identifier. That identifier lets admins correlate OTEL events with Compliance API records, so she can line up a Claude Cowork event with the Compliance API entry for the same account. Anthropic announced this on April 9, 2026. OpenTelemetry is available on Team and Enterprise plans.